A conference gets postponed an hour after its organiser's tool sent Claude a bulk job of speaker introductions. The introductions are now unwanted, so the developer wants a "stop" button on the Rust admin page.

The Message Batches API has a cancel operation for this. In the Anthropic Rust SDK, it is an async method on the handle returned by `client.messages().batches()`, and it takes the id of the batch:

```rust
let batches = client.messages().batches();
batches.cancel(&batch.id).await?;
```

The id is the one returned by `create` at submission, which the tool should already have stored, given that a batch can take up to 24 hours. If the tool reads the batch's results later, it matches each line's `MessageBatchResult`. Canceled requests fall into the catch-all arm after `Succeeded` and `Errored`, where `other.kind()` identifies them.